On a freshly set up computer, Henrik tries to run his sports club's video coaching app on Android, and the tooling acts as if the Android tools were missing. The app uses React Native with the Zoom Video SDK.

The Zoom plugin for Claude, in the GitHub repository anthropics/knowledge-work-plugins, handles this in its React Native Video SDK troubleshooting guide as the React Native CLI not detecting the Android SDK or adb. It gives two steps.

First, add the file `android/local.properties` with a valid `sdk.dir`.

Second, make sure that `ANDROID_HOME`, `ANDROID_SDK_ROOT` and PATH are set, with PATH including `platform-tools`. They must be set in the shell that runs this command:

```
react-native run-android
```

Henrik should check those values in the same terminal where he launches the app, because that is the shell the guide's condition applies to.